Quillit, a Civicom product for qualitative market researchers, uses Claude to summarize interview transcripts, distilling key points from lengthy conversations. Claude also powers querying of qualitative data, so researchers can ask specific questions about it. A further use described in Anthropic's case study is generating contextual citations, which are precise references to transcripts and video recordings.